**I only want to change how the repo gets fetched on our self-hosted Claude Code runner. Do I have to reimplement the whole session flow?**

No. Lifecycle hooks replace individual stages of the runner's per-session pipeline with your own scripts. Put them in a directory and point the runner at it when you start it, using either the `--hooks-dir <path>` flag or the `SELF_HOSTED_RUNNER_HOOKS_DIR` environment variable.

The runner looks in that directory for executable files with well-known names, such as `checkout`. Any hook that isn't present falls through to the built-in behavior, so you write only the ones you need. In your case, a single `checkout` hook replaces the built-in clone and fetch. Claude Code self-hosted environments are in public beta on Team and Enterprise plans.